**Q: Where do the official MCP extensions actually live? Is it one repo per extension?**

They're on GitHub, inside the Model Context Protocol organization at https://github.com/modelcontextprotocol/. Look for repositories whose names begin with `ext-`, such as `ext-auth`, `ext-apps`, `ext-tasks` and `ext-skills`.

The mapping isn't necessarily one to one. A single repository can hold several related MCP (Model Context Protocol) extensions, and those extensions can be at different lifecycle stages (Experimental, Beta or Stable). As an example of grouping, `modelcontextprotocol/ext-auth` contains both OAuth Client Credentials and Enterprise-Managed Authorization. Because stages can differ inside one repository, check the stage of the particular extension you plan to use and don't assume it applies to the whole repository.